A hobbyist writing a Zoom client for his astronomy club works mostly in a terminal. He wants to see everything the SDK obliges him to implement, look up one signature, and confirm that his class is complete.

The partner-built Zoom plugin's Virtual Method Implementation Guide (anthropics/knowledge-work-plugins), based on Zoom Windows Meeting SDK v6.7.2.26830, has a command for each step:

```bash
grep "= 0" SDK/x64/h/*.h
grep -A 5 "onAuthenticationReturn" SDK/x64/h/auth_service_interface.h
grep "override" src/AuthServiceEventListener.h
```

The first lists all pure virtual methods in the SDK headers, the ones marked `= 0` that a listener must implement. The second finds a method's signature, here `onAuthenticationReturn`, so that he can copy it exactly. The third shows the methods that his own header overrides, and their number should match the SDK's count. For `IAuthServiceEvent` in this SDK version, the guide puts that count at 6.